# Which request tests a telemetry destination on your platform?

The operation is the same in three environments: a POST to a path ending in `/v1/organizations/telemetry_destinations/{destination_id}/test` sends one test span and reports the destination's answer. In each command, `$DESTINATION_ID` holds the destination's string ID, which starts with `tdst_`. All three commands include `anthropic-version`, a header that this endpoint treats as optional. The host and the authentication are what differ.

**If you call the Claude API directly,** send an empty-body POST with your API key as a bearer token:

```bash
curl https://api.anthropic.com/v1/organizations/telemetry_destinations/$DESTINATION_ID/test \
    -X POST \
    -H 'Content-Length: 0' \
    -H 'anthropic-version: 2026-10-21' \
    -H "Authorization: Bearer $ANTHROPIC_API_KEY"
```

**If you use Claude Platform on AWS,** sign the request with SigV4, use the regional host and add the workspace ID header:

```bash
curl https://aws-external-anthropic.$AWS_REGION.api.aws/v1/organizations/telemetry_destinations/$DESTINATION_ID/test \
    -X POST \
    -H 'anthropic-version: 2026-10-21' \
    --aws-sigv4 "aws:amz:$AWS_REGION:aws-external-anthropic" \
    --user "$AWS_ACCESS_KEY_ID:$AWS_SECRET_ACCESS_KEY" \
    -H "x-amz-security-token: $AWS_SESSION_TOKEN" \
    -H "anthropic-workspace-id: $ANTHROPIC_AWS_WORKSPACE_ID"
```

**If you use Google Cloud (Anthropic managed),** put your project in the URL and pass a gcloud access token as the bearer token:

```bash
curl https://claude.googleapis.com/v1/projects/$ANTHROPIC_GOOGLE_CLOUD_PROJECT/locations/global/claudeOrganization/invoke/v1/organizations/telemetry_destinations/$DESTINATION_ID/test \
    -X POST \
    -H 'Content-Length: 0' \
    -H 'anthropic-version: 2026-10-21' \
    -H "Authorization: Bearer $(gcloud auth application-default print-access-token)"
```

Two details separate the hosts. The AWS host name contains the region, taken from `$AWS_REGION`, and the same region appears in the SigV4 argument. The Google Cloud URL uses the location `global` and places the `/v1/organizations/...` path after `claudeOrganization/invoke`.